An IT administrator rolls out Claude Code across a company and has two requests on his desk. The tooling group wants its internal plugins suggested to developers when they are relevant. Another team wants its claude.ai cloud connectors to load even though the company manages its MCP servers in a central file.

Each request maps to a managed setting, which is a setting that administrators control.

For the first, Claude Code 2.1.152 added `pluginSuggestionMarketplaces`. Admins use it to allowlist org marketplaces whose plugins may be suggested through context-aware tips. The administrator adds the tooling group's marketplace to that allowlist.

For the second, Claude Code 2.1.149 added `allowAllClaudeAiMcps`, an Enterprise managed setting. It loads claude.ai cloud MCP connectors alongside `managed-mcp.json`, so the team gets its cloud connectors together with the servers in the managed file.